A warehouse inventory tool shows a small colored badge beside each agent job. Its developer started with two colors, busy and not busy, and soon found jobs that matched neither: one was recovering from a hiccup, and another had ended for good.

Claude Managed Agents (beta) reports a status on every session, and there are four values to map:

- `idle`: the agent is waiting for input.
- `running`: the agent is actively executing.
- `rescheduling`: a transient error occurred, and the session is retrying automatically.
- `terminated`: the session has ended.

Four badge colors therefore cover every case. The `rescheduling` badge can be labeled as retrying, since the retry happens automatically. With the Python SDK, the value comes from retrieving the session:

```python
retrieved = client.beta.sessions.retrieve(session.id)
print(f"Status: {retrieved.status}")
```